The `cease-desist` skill belongs to the IP Counsel plugin (`ip-legal`) in Anthropic's GitHub repository `anthropics/claude-for-legal`, and it runs in one of two modes. With `--send`, it drafts a cease-and-desist (C&D) letter calibrated to the user's enforcement posture. With `--receive`, it triages a C&D that someone sent to the user and produces a structured options memo with a recommendation.

```
/ip-legal:cease-desist --send
/ip-legal:cease-desist --receive
```